**How the example gateway on AWS authenticates, and what it runs on**

Authentication to Amazon Bedrock through an IAM role is one of four elements in an example architecture for Claude apps gateway. The other three are AWS Secrets Manager, Amazon RDS for PostgreSQL, and a choice between EKS and ECS on Fargate. Together they make up the AWS reference deployment that the anthropics/claude-code GitHub repository provides in its `examples/gateway/aws` directory. Users are told to adapt those files to their own environment, since they are a working example without production support.